**Eligibility status of the effort parameter**

Effort, the Claude Platform parameter that controls how many tokens Claude spends on a response, is a stable feature offered on select models rather than all of them. Examples of supported models are Claude Opus 5.6, Claude Sonnet 5.6 and Claude Haiku 5.5. The feature is eligible for zero data retention (ZDR), although restrictions apply to Covered Models. It is eligible for HIPAA readiness as well.